**Similar goals, different skills: comparing routes in the Zoom plugin's `zoom-general` skill**

Several Zoom integration goals sound alike but lead to separate skills. The `zoom-general` reference skill, in the partner-built Zoom plugin of Anthropic's knowledge-work-plugins repository, separates them as follows.

| Area | First goal | Skill | Second goal | Skill |
|---|---|---|---|---|
| Events | HTTP push notifications | `zoom-webhooks` | Low-latency WebSocket notifications | `zoom-websockets` |
| Media | Live audio, video and transcripts from meetings | `zoom-rtms` | Transcribing uploaded or stored media with AI Services Scribe | `scribe` |
| Meetings | Embedding Zoom meetings in an app | `zoom-meeting-sdk` | Custom web UI around a real Zoom meeting | `zoom-meeting-sdk-web-component-view` |
| Video | Custom video experiences | `zoom-video-sdk` | Pre-built UI components for Video SDK | `zoom-ui-toolkit` |
| Automation | Deterministic automation, configuration or reporting | `zoom-rest-api` | AI-driven tool workflows (AI Companion/agents) over Zoom data | `zoom-mcp` |

In the events row, the delivery channel decides the skill. In the media row, the question is whether the content is live or already uploaded or stored. Custom video through `zoom-video-sdk` spans Web, React Native, Flutter, Android, iOS, macOS, Unity and Linux. An app that runs inside the Zoom client, as opposed to bringing a meeting into its own interface, is routed to `zoom-apps-sdk`.

The automation row is not always a choice between two options. The REST route offers explicit request control, and an enterprise AI system that wants a stable API core with an AI tool layer on top combines `zoom-rest-api` with `zoom-mcp`. AI-driven Whiteboard work over Zoom Whiteboard MCP has its own route, `zoom-mcp/whiteboard`. Implementing OAuth, whatever the grant type, goes to `zoom-oauth`.